Declining everything outside a product's task requires noticing it first. Anthropic's recommendation for Claude Platform builders is to run a lightweight model over end customers' input and over Claude's responses as well. This practice is the "screen requests and replies" guardrail, part of the group that keeps limits working so an offering remains non-promptable, a classification that depends on product-enforced limits.